`"expires_in": 600` tells your back end how many seconds a `request_uri` stays valid in Sign in with Claude, a beta service. Both fields arrive together when `auth.claude.com` accepts a pushed authorization request, the call in which your back end sends the sign-in values directly instead of through the browser. The status is HTTP 201 and the body has this shape:

```json
{
  "request_uri": "urn:ietf:params:oauth:request_uri:EXAMPLE",
  "expires_in": 600
}
```

The `request_uri` value is a URN. You pass it, together with your client ID, in the browser's redirect to `/oauth/authorize`.